`path_prefixes` lists the paths that get a Bundle credential in the Claude Tag API (beta, Claude Enterprise only). Each entry is compared as leading text. `/v1/data` matches every path that starts with those characters, including `/v1/data-2`. `/v1/data/` matches paths under `/v1/data/` but not `/v1/data` itself. An empty list matches every path, and sending JSON `null` stores an empty list. Path prefixes don't replace the service's own permissions, so limit the secret at the service too.